Four stages, in a fixed order, make up the life of a video session: it is joined, it is active, it is left or closed, and it is destroyed. Written as Join → Active → Leave/Close → Destroy, this is the session lifecycle that the Zoom plugin's ui-toolkit skill, in Anthropic's knowledge-work-plugins repository, gives for the Zoom Video SDK UI Toolkit. The same skill explains the toolkit's architecture as an internal wrapper around the Video SDK.